An epidemiologist, Tomás, has just finished importing his work from Claude for Government Web into Claude Desktop and wants to pick up a discussion about survey design where he left it. He is unsure where everything went and whether old threads can still be used.

Imported conversations appear in the Claude Desktop sidebar, and imported projects appear under Projects. To continue a conversation, Tomás opens it and sends a message. The first time he does this in an imported conversation, Claude asks him to confirm, and he selects Trust and resume. That confirmation comes up once in each imported conversation, so when he later reopens a different one about data cleaning and sends his first message there, he selects Trust and resume again.